# Timeline of INC-2036, a fictional incident in Anthropic's oncall-kit

Anthropic's GitHub repository `anthropics/oncall-kit` includes a short invented incident thread at `test-fixtures/corpus/threads/INC-2036.md`. Its heading gives the date 2026-05-24 and carries the label "FICTIONAL — test fixture", so it records no real outage. The thread reads like a chat channel, and its events run in this order:

1. **Alert, 11:17 on 2026-05-24.** An account named alerts-bot reports that `deploy-error-rate` is firing and points readers to #ci-alerts.
2. **Acknowledgement.** Priya Shah, the on-call engineer in the story, replies "on it."
3. **Investigation.** She lists three checks: error rate by release tag, a diff of the release against the previous one, and the canary results in the pipeline.
4. **Root cause.** She writes that a "config-only deploy flipped feature flag default."
5. **Fix.** The remedy is a reverted config, and she asks a colleague to carry it out: "@Jordan can you do the revert?"
6. **Resolution, marked +21m.** She posts "metrics back to baseline. resolving."

Only two accounts post in the thread, alerts-bot and Priya Shah. Jordan is mentioned but never writes a message. The file opens with a 2026 Anthropic PBC copyright notice and the Apache-2.0 license identifier. The On-Call Kit that contains it is a reference implementation for putting Claude in a team's incident channel, and its README says that it is not maintained and does not accept contributions.